**Q: I'm nervous about clicking "Get Pro annual plan" in Claude. Does that button commit me to a year before I've even seen what it costs?**

No, you see the cost first. When you move a Claude Pro plan from monthly to annual billing, selecting "Get Pro annual plan" on the upgrade page leads to another screen that shows the annual price for your review. The final step, clicking "Confirm subscription," comes after that.

The full order is Settings > Billing, then "Adjust plan" beside your Pro subscription details, then "Get Pro annual plan," then the price screen, and last "Confirm subscription." Read the price carefully on that screen, because the change to annual billing takes effect immediately once you confirm.